A supervising editor at a research shop, Farid keeps sending back drafts whose opening paragraph is database text copied word for word. He wants an opening that is short and tells an investor something useful.

The tear-sheet skill in the S&P Global plugin (repository anthropics/financial-services) addresses this in the Business Description of its Equity Research Tear Sheet, a dense snapshot for buy-side or sell-side analysts. It asks for 2-3 tight sentences and instructs Claude: "Rewrite in your own words for an analyst audience."

The CIQ company summary, meaning the description from S&P Capital IQ, must not be pasted verbatim. The skill treats that summary as an input, and the output should be concise and oriented toward the investment thesis. Farid can therefore check a draft on three points: its length, its original wording and its relevance to the thesis.